# A conversation about upgrading Claude Opus while keeping task budgets

*Two engineers discuss an agent that runs Claude Opus 4.8 on Microsoft Foundry (hosted on Azure).*

**Priya:** I want to move us to Claude Opus 5.6. Does anything block it?

**Tomas:** Our requests set a task budget, the advisory token allowance that Claude paces an agentic loop against. It's a beta feature, and each platform supports it only on select models. That holds for the Claude API, Claude Platform on AWS, Claude Models on Google Cloud and Microsoft Foundry alike.

**Priya:** Surely a newer Opus is covered if 4.8 is.

**Tomas:** Not on Azure hosting. Opus 5.6 has task budgets on the Claude API, on AWS, on both Google Cloud offerings, Anthropic managed and Google managed, and on Foundry hosted on Anthropic. Foundry hosted on Azure doesn't list it. Claude Opus 4.7 has exactly the same gap.

**Priya:** What can we pick without changing hosts?

**Tomas:** There are six choices. Three are Opus models, Claude Opus 5.5, Claude Opus 5 and our current Claude Opus 4.8. The others are Claude Sonnet 5.6, Claude Sonnet 5.5 and Claude Haiku 5.5. No platform has a shorter list.

**Priya:** Would Opus 5.5 tie us to Azure?

**Tomas:** No. Those six are the models that every listed platform supports for task budgets, so the feature would follow us anywhere.

**Priya:** Then we take Opus 5.5 now. If we need Opus 5.6 with task budgets, we move to a platform that lists it.